The server container won't start the release's binaries, and a sysadmin helping with a library's book-recommendation agent can't see why. The download looks intact. His shell profile sets `umask 077`, as it has for years.

That setting explains the failure. When the self-hosted Claude Managed Agents release archive is extracted under a umask stricter than `022`, the binaries lose their execute permission for other users, and the server container can't start them. The fix is to set the umask to `022` and extract the archive again:

```bash
umask 022
tar -xzf <archive>.tar.gz && cd <archive>/compose
```

He replaces `<archive>` with the archive's name, without `.tar.gz`. The command leaves him in the `compose` directory, which is where the work on the Docker Compose stack is done, including creating `.env` and starting the containers. This stack is for development use.